**Three lines of Python that need no extra file**

Getting text out of `file.pdf` is simple enough that an Agent Skill can show it directly in its main instructions, so Claude does not open a second file:

```python
import pdfplumber
with pdfplumber.open("file.pdf") as pdf:
    text = pdf.pages[0].extract_text()
```

Larger topics are handled differently: filling forms, the complete method reference and usage examples each occupy a separate linked file that Claude loads when a task calls for it. Anthropic uses this split in the `SKILL.md` of its `pdf-processing` example Skill, where the pdfplumber code appears under the heading "Quick start".